**My understanding is that in Anthropic's beta organization API, a GET on the invites path gives me all our invites, and adding an ID gives me just one. Do I have that right?**

That's correct. These are two separate read operations. List Invites lists the organization's invites, and Get Invite retrieves one invite by its ID:

```
GET /v1/organizations/invites
GET /v1/organizations/invites/{invite_id}
```

The first line is List Invites and the second is Get Invite, where `{invite_id}` is replaced by the ID of the invite you want. Both use the `GET` method, so the presence of the ID segment is what separates them.